**`org = client.beta.organization.retrieve()` and the shape shared across SDKs**

`client.beta.organization.retrieve()` reads organization info through the Claude Admin API in Python. Every common Admin API operation follows the same shape in each SDK language, so a Python call maps to the others by spelling. TypeScript writes sub-resources in camelCase (`apiKeys` for `api_keys`), and Go reads organization info with `Organization.Get(ctx)`. The Admin API is in SDK releases from August 26, 2026 on.

```python
org = client.beta.organization.retrieve()
```